# How to export Claude Docs documents with the Compliance API (beta)

Most content in a Compliance API export has to be discovered inside chats. Chat files, generated files and chat artifacts have no listing of their own: their IDs come from the `files`, `generated_files` and `artifacts` arrays on each message, or from the project attachments endpoint for project-level uploads. The artifacts that List code artifacts returns are the exception, and Claude Docs documents are among them. Downloading those documents is in beta, and the endpoints serve Claude Enterprise organizations using a Compliance Access Key with `read:compliance_user_data`.

**1. List.** Call List code artifacts and keep the entries whose `artifact_type` is `claude_docs`.

**2. Don't look for a version.** On these entries `versions` is an empty list and `published_version_id` is `null`. Both values are normal for a Claude Docs document, and the download is addressed by the artifact's ID.

**3. Download.** Request the content with `multi_file_format=zip`:

```bash
curl --fail-with-body -sS \
  "https://api.anthropic.com/v1/compliance/apps/code/artifacts/$ARTIFACT_ID/content?multi_file_format=zip" \
  -H "x-api-key: $ANTHROPIC_COMPLIANCE_ACCESS_KEY" \
  -H "anthropic-version: 2026-10-21" \
  --output "$ARTIFACT_ID.zip"
```

**4. Unpack.** The ZIP archive has a Word (.docx) file for each tab that holds text. A document with five tabs, of which three contain text, yields three files.

**5. Record what is missing.** The archive reflects the current text only. It leaves out comments, uploaded files and edit history, so earlier wording cannot be read from it.